On the day of a termination, the final paycheck should be ready in the correct amount and delivered according to the researched rule. Continuation-coverage notices under COBRA or state analogs and the state unemployment notice should be prepared, any severance agreement should carry the consideration period required for that specific situation, and property return and access cutoff should be coordinated. These items form the "Checklist for term day" in the default memo template of `/termination-review`, a skill in the employment-legal plugin of Anthropic's claude-for-legal repository.